Helper requests in Claude for M365, the extra calls that the Office add-in sends to the model endpoint besides chat messages, include some that are specific to one app. In Word and PowerPoint, they check how the document or a slide looks after Claude edits it. Word also uses them to check Claude's reasoning before it edits legal language. In Outlook, they rewrite a passage the user selects in a draft and learn the user's writing style from recent sent mail each time the user agrees. While learning draft preferences is on, they also learn draft preferences from the user's edits to drafts.